**Custom connector counts on a Claude Enterprise MCP tunnel**

A custom connector makes one tunneled MCP server available in claude.ai, and each server needs exactly one. The count follows servers, not installs: when another install of an existing tunnel is deployed, every server that already has a connector is skipped. Adding the connector is the job of an Owner (Owner or Primary Owner). The engineer supplies what the Owner enters: the connector URL, the authentication settings to choose, and any OAuth client ID.